To learn why an embedded Zoom meeting connection closed, the Zoom plugin's Component View example checks for the state 'Closed' and then looks at `payload.reason`. 'Closed' is one of four values that `payload.state` can hold; the other three are 'Connecting', 'Connected' and 'Reconnecting'. The event that delivers these states in Zoom's Component View (`ZoomMtgEmbedded`) is `connection-change`, documented in the anthropics/knowledge-work-plugins repository.

```javascript
client.on('connection-change', (payload) => {
  // payload.state: 'Connecting', 'Connected', 'Reconnecting', 'Closed'
  if (payload.state === 'Closed') {
    console.log('Reason:', payload.reason);
  }
});
```